`unknown_error` is one of the error types inside a `session.error` event in Claude Managed Agents (beta, Claude API). It means that an unknown or unexpected error occurred during session execution, and it serves as the fallback variant. It has a human-readable `message` and a `retry_status` that says what the client should do next. Clients that don't recognize a new error code can match on `retry_status` and `message` alone.